Five phrases serve as triggers for the Zoom plugin's guidance on Zoom Virtual Agent in Android apps: "virtual agent android", "android webview zva", "zoomCampaignSdk:ready android", "support_handoff android" and "javascriptinterface". They appear in the front matter of a skill that also carries the setting `user-invocable: false`. The skill holding these settings is `virtual-agent/android`, found in the partner-built Zoom plugin in Anthropic's knowledge-work-plugins repository.